One service at a publishing company hosts two agents built with the Claude Agent SDK: a proofreader and a research assistant. Their maintainer, Kofi, wants detailed records from the research assistant and only counters from the proofreader. Variables set in the shell apply to both alike.

Per-call options solve this. OpenTelemetry variables can go in `ClaudeAgentOptions.env` (Python) or `options.env` (TypeScript), the choice when agents in one process need different telemetry settings. The languages differ: Python merges `env` on top of the inherited environment, while TypeScript replaces it entirely. TypeScript code must include `...process.env` to keep `PATH`, `ANTHROPIC_API_KEY`, and other variables.

```python
options = ClaudeAgentOptions(env={
    "CLAUDE_CODE_ENABLE_TELEMETRY": "1",
    "OTEL_METRICS_EXPORTER": "otlp",
})
```

```typescript
const options = {
  env: {
    ...process.env,
    CLAUDE_CODE_ENABLE_TELEMETRY: "1",
    OTEL_METRICS_EXPORTER: "otlp",
  },
};
```

Kofi adds `OTEL_LOGS_EXPORTER` only to the research assistant's set.